**Q: Two of my sequence enrollments failed in the Common Room plugin. I figured compose-outreach would just retry them on its own. Won't it?**

A: It is told not to. After enrolling, the compose-outreach skill has Claude read `commonroom_list_action_logs` with the `runId` and report each contact's outcome as succeeded, failed (with the reason) or pending. The skill forbids automatic retries because a repeat starts a new run and can enroll contacts twice. Claude instead offers to rerun only the failed contacts, and does so after the seller agrees. For your two failures, the prescribed path is to show you the reasons and then wait for your go-ahead on rerunning just those two.